**Design note: why MCP transport authors needed MUST instead of SHOULD**

A transport carries Model Context Protocol (MCP) messages between client and server. In the 2025-11-25 specification, the Streamable HTTP transport had two relevant rules. Requests and notifications sent while answering a client's POST **SHOULD** relate to that client request. On the optional GET SSE stream, the server **MAY** send requests and notifications, which **SHOULD** be unrelated to any concurrently running client request. The GET stream thus allowed unsolicited requests, yet server authors could not rely on it because it was optional.

SEP-2260 (created 2026-02-16, Final) examined leaving that **SHOULD** language untouched and rejected the idea. Unchanged wording blocks future transport implementations, and it leaves implementers unsure whether a server may send `roots/list`, `sampling/createMessage` or `elicitation/create` independently of a client request.

A gentler fix, soft deprecation through **SHOULD NOT** wording, failed for a related reason. A pattern that is merely discouraged stays ambiguous, which prevents transport simplification. The standalone behavior had also never been intentionally supported.

The accepted change made POST-stream messages a **MUST** relate to the originating request. It limited standalone GET streams to notifications and pings, and stated that the three request types **MUST NOT** be sent on them. Future transport implementations were given these guarantees:

- Sampling and elicitation requests occur only within the scope of a client-initiated request.
- Arbitrary server-initiated request/response flows on standalone channels need no support.
- Request correlation and lifecycle management become simpler.

These points describe the design at the time of acceptance. For binding requirements, a transport author consults the current MCP specification and its changelog.